**The `catalysts` command in Anthropic's equity-research plugin**

Anthropic's GitHub repository anthropics/financial-services holds reference agents, skills and data connectors for investment banking, equity research, private equity and wealth management. Part of it is organized as vertical plugins, which bundle skills, slash commands and data connectors by financial-services vertical. The equity-research plugin includes a slash command named `catalysts`, and its stated purpose is to view or update the catalyst calendar. In equity research, a catalyst is an event that may move a stock, and the coverage universe is the set of companies being followed.

The command is defined in `plugins/vertical-plugins/equity-research/commands/catalysts.md`. The whole file reads:

```markdown
---
description: View or update the catalyst calendar
argument-hint: "[timeframe, e.g. 'next 2 weeks']"
---

Load the `catalyst-calendar` skill to build or review upcoming catalysts across the coverage universe.

If a timeframe is provided, use it. Otherwise default to the next 2 weeks.
```

Two fields sit in the header. The `description` field says what the command is for, and `argument-hint` shows that it accepts a timeframe, giving 'next 2 weeks' as a sample value.

The body holds two instructions for Claude. The first hands the work to a skill: Claude is told to load `catalyst-calendar` and use it to build or review upcoming catalysts across the coverage universe. The second sets the period. The timeframe is optional, so Claude is told to use one when the user provides it and to default to the next 2 weeks when none is given.

The repository's README states that nothing in the repository constitutes investment, legal, tax or accounting advice, and that users are responsible for verifying outputs.